**User profile access type on Amazon Bedrock: am I forced into one value?**

No, Amazon Bedrock supports both. Claude user profiles, which attribute requests to end customers, have two access types, `application` and `passthrough`, and either one works there. Claude Models on Google Cloud (Google managed) behaves the same way in this respect: you can use `application` or `passthrough`.

Check the exact Google Cloud offering before relying on this. The statement covers the Google managed offering, while Claude Models on Google Cloud (Anthropic managed) is a separate offering with its own user profile setup. On the two platforms named here, the platform itself doesn't rule out either access type.